# Comparison: Comments, Docstrings and Checking Tools in the Computer Use Demo

The contributing guidelines for Anthropic's Computer Use Demo (in the anthropics/claude-quickstarts repository) treat two kinds of in-code explanation differently, and they assign three tools to three separate jobs.

## Inline comments versus docstrings

Inline comments are to be avoided, because code should be self-documenting. The standards that sit alongside this rule ask for clear, descriptive names for variables and functions, functions that stay focused on a single purpose, type hints on all Python functions, and PEP 8 style.

Docstrings are expected on all public classes and methods. Their length depends on the function:

| Function | Docstring |
|---|---|
| Simple | Concise, a single line |
| Complex | A brief description, args/parameters if not obvious, return value if not obvious, and any important notes about behavior |

Outside the code, contributors document new features and changes and keep README.md current.

## The three code quality tools

| Tool | Purpose | Details |
|---|---|---|
| Ruff | Linting and formatting | Enabled rules are in `ruff.toml` |
| Pyright | Type checking | Configured in `pyproject.toml` |
| Pre-commit | Automated checks before commits | Works through pre-commit hooks |

Ruff covers two tasks and has a command for each:

```bash
ruff check .
ruff format .
```

Linting uses `ruff check .`, while `ruff format .` handles formatting. Ruff and Pyright also differ in where a contributor looks for settings, since Ruff's rules have their own file and Pyright's configuration is in `pyproject.toml`.